The advisor tool's stated benefit, at its beta launch on the Claude API on April 9, 2026, concerned cost and quality together. The tool pairs a faster executor model with a higher-intelligence advisor model. In long-horizon agentic workloads, quality came close to what the advisor model would reach working solo, while the bulk of token generation happened at executor-model rates. The claim was "close to" advisor-solo quality, not equal to it. The beta header was `advisor-tool-2026-03-01`.